A developer can still read a store's memories through the API, delete them, redact old versions and even delete the store, yet cannot add or edit a memory, update the store, or attach it to a new session. In Claude Managed Agents that combination describes a memory store (the public beta collection of text documents that persists across sessions) after `archive` has been applied. There is no way back from it, because the store cannot be unarchived.